**Fields of `BetaBrowserFormInputInput`**

`BetaBrowserFormInputInput`, the input of the `form_input` action in the Claude API's beta browser toolset, has three fields. `target` is a `BetaBrowserRefTarget`, meaning an element reference. `value` is a `BetaBrowserFormInputValue`, which can be a string, a number or a boolean. `tab_id` is optional and picks the tab to act on.

```json
{
  "target": { "type": "ref", "ref": "ref_7" },
  "value": "blue shoes",
  "tab_id": null
}
```